**Does the Markifact Facebook Ads plugin for Claude do reporting, or only campaign setup?**

It does reporting too. The Claude marketplace listing for Facebook Ads by Markifact says that Markifact's Facebook Ads MCP "pulls Ads Manager reports with breakdowns." Ads Manager here is Meta Ads Manager, which the listing names when describing the plugin's Facebook Ads work, Instagram ads included. Reporting sits alongside the other jobs the listing gives the plugin, which are building campaigns, ad sets and ads and managing budgets, bids, audiences and creatives. The listing does not name the specific breakdowns that the reports support.